**Q: True or false: cached tokens don't count against Claude's context window.**

False. Prompt caching on Claude Platform leaves the number of tokens in context exactly as it was. Cached tool definitions still occupy their space in the window. What caching lowers is the amount you pay for those tokens on subsequent requests, which helps when the same definitions are sent repeatedly.

If your problem is room rather than cost, use a different approach. Tool search keeps tool definitions out of context until Claude asks for them. Context editing removes old `tool_result` blocks, the returned tool outputs, from the history. Programmatic tool calling keeps intermediate results from entering the history at all. Prompt caching can run alongside any of them.